Marcus maintains a web service and has started running Claude Code in cloud sessions. His project needs a few variables set and some preparation steps done before any real work begins, so he pastes the same setup instructions at the top of every prompt. He also wants control over what those sessions can reach on the network.

Those settings belong in a cloud environment. In Claude Code, cloud environments configure three things for cloud sessions: network access, environment variables and setup scripts. Marcus can move the variables and preparation steps out of his prompts and into that configuration.

His cloud scheduled tasks (saved Claude Code configurations that run automatically, in research preview) use an environment too. To pick one for a task, he opens the task's detail page, opens the menu next to its name, selects **Edit**, chooses from the cloud environment selector and saves his changes.